For months, a freelance developer kept her scheduling bot quick and cheap by giving Claude a small, fixed reasoning allowance. After she moved to Claude Sonnet 5.5, each request came back as a 400 error, and she still wants a way to favor speed.

The cause is the legacy `budget_tokens` setting for extended thinking, Claude's reasoning before it answers. The fix is to switch to adaptive thinking, where the model decides how much to think, and to set an effort level. In the Python SDK:

```python
import anthropic

client = anthropic.Anthropic()
response = client.messages.create(
    model="claude-sonnet-5-5",
    max_tokens=16000,
    thinking={"type": "adaptive"},
    output_config={"effort": "medium"},
    messages=[{"role": "user", "content": "Order these five meetings."}],
)
```

Effort defaults to `"high"`. The levels `"medium"` and `"low"` suit cases where latency and cost matter more than depth, while `"xhigh"` and `"max"` are for the hardest problems. At lower levels, Claude Sonnet 5.5 may skip thinking and return no thinking block.